# Timeline of a Contribution to the Computer Use Demo

A change to the Computer Use Demo quickstart in Anthropic's anthropics/claude-quickstarts repository moves through the stages below, drawn from the development setup, development process and pull request process in its `CONTRIBUTING.md`.

**Stage 1: Environment.** The contributor creates a Python virtual environment with `python -m venv .venv`. On Unix it is activated with `source .venv/bin/activate`, and on Windows with `.venv\Scripts\activate`.

**Stage 2: Dependencies and hooks.** Running `pip install -r dev-requirements.txt` installs the development dependencies. After that, `pre-commit install` sets up the pre-commit hooks, which completes the three setup steps.

**Stage 3: Fork and branch.** Development begins when the contributor forks the repository and creates a branch to hold the changes.

**Stage 4: The changes.** Code is written according to the project's coding standards.

**Stage 5: Supporting work.** The pull request process opens with two tasks, updating documentation as needed and adding tests for new functionality.

**Stage 6: Checks.** Everything on the project's list has to pass. That list consists of all tests, Ruff linting, type checking, and the pre-commit hooks installed in Stage 2.

**Stage 7: Submission and review.** The contributor submits a pull request that carries a clear description of the changes and requests review from the maintainers.

**Stage 8: Feedback.** Addressing review feedback is the fifth and last step of the pull request process.